Run against a support-desk agent built for Claude Opus 5, Claude Code's `/claude-api prompt-audit` command ranked this finding first:

```text
1. budget_tokens returns a 400 on Opus 5 (support_agent.py:10). This code
   does not run against its own target model.
```

It next flagged contradictory rules, such as confirming before every refund versus processing every eligible refund immediately. Its third finding was a `<scratchpad>` reasoning scaffold and a mandatory 6-step procedure that fought the model, forcing four tool calls on a "where's my package" ticket.